**The slice decides, in both directions**

The slice is the full set of conversations replayed while migrating a Claude API harness to preserved thinking, the check that invalidates `thinking` blocks after history edits on models such as Claude Haiku 5.5. Keep-or-revert decisions are made on the slice as a whole. The rule is symmetric: a single conversation that improves sharply does not justify keeping a fix, and a single conversation that gets worse does not justify reverting it.